**Which Claude API parameter caps the number of calls in an agent loop?**

That cap lives in your application's code: count the calls per task and end the loop at your limit. It is a stop, a limit enforced outside the model and invisible to it. Its partner is a signal, something the model sees but nothing enforces: a last-call message. On the turn before the cap, tell Claude that its next call is its last, so it answers instead of being cut off. Send this as a new message, or at the end of each of that turn's tool results. Check your model first, because some Claude models read harness text (text your loop adds) inside or straight after a tool result as a possible prompt injection.